# Access review: a request for a write-only project tag key

**Request.** A developer asks for a Claude Admin API key that holds only the `write:project_tags` scope, to label claude.ai projects with project tags. A project tag pairs a tag key (such as `team`) with a value (such as `growth`). The Admin API for project tags is in beta under the header `ce-project-tags-2026-10-09`.

**The write endpoints.** Two project tag endpoints change data. Both paths follow `https://api.anthropic.com/v1/organizations/apps`:

```
POST /project_tag_keys/{project_tag_key_id}/values   (Add Project Tag Value)
POST /projects/{claude_project_id}/tags              (Update Project Tags)
```

**Finding 1: write-only is not blind.** Every request that sets or removes tags returns all of the project's tags. A key limited to `write:project_tags` therefore sees a project's full tag set when it updates that project.

**Finding 2: the key reaches further than its requester.** In claude.ai, setting a project's tags is open only to people who can edit that project. An Admin API key with the project tag scopes reads and sets tags on projects throughout its organization, including private ones. Projects that return a `404` error are the exception.

**Finding 3: required tags have no protection from the key.** An organization owner can make a tag key required on newly created projects at https://claude.ai/admin-settings/tags. People in claude.ai can change such a value but can't take it off. The Admin API key can remove it, and the API doesn't report which tag keys are required, so the script can't discover them by itself.

**Outcome.** Approved. Before the script removes any tags, the developer gets the names of the required tag keys from an owner and excludes them from removals.